**Worked example: turning equipment photos into maintenance records**

Technicians at a wind-farm operator photograph damaged parts, and an application built on the Claude Messages API turns each photo into a record. Four decisions shape the request.

*Reading the photo.* Vision is the feature through which Claude reads and analyzes images sent to it. It belongs to the features that work across the Claude Platform's APIs, and its own page states where it is available.

*Shaping the answer.* The database expects fixed fields such as part name and damage type. Structured outputs make Claude's response follow a JSON schema that the developer supplies. Since the record already exists as a type in the code, the team uses the SDK's typed structured output helpers, which derive the schema from that type and parse the response back into it.

*Calling tools.* Each photo has to trigger a parts lookup, so forced tool use makes Claude call that specific tool and not reply directly. The operator also has a large catalog of other tools, and the tool search tool lets Claude search it and load just the definitions that it needs. A warranty check is slow, so it becomes an async tool: the application answers the call at once, Claude carries on, and the result is sent when ready.

*Trusting tool inputs.* Strict tool use holds Claude's inputs to each tool's JSON Schema. The interface also displays the lookup input as it is written, through fine-grained tool streaming, which skips the server's buffering and JSON check. On models later than Claude 5.5, the input of a strict tool can come in larger parts or all at once, so the display has to handle that case.